**Git repositories, folders, and aliases in a Claude Code marketplace entry**

A plugin in a git repository is listed in `marketplace.json` with a `github`, `url`, or `git-subdir` source, and a plugin in a folder of the marketplace is listed with a relative path. An aliased npm package is listed under its own name. Writing a git address, a folder or `file:` path, or an `npm:` alias as an npm package stops the install before any fetch, and Claude Code's error states the value and why it was refused. That check applies to the `package` field of the `npm` plugin source.